A support engineer, Kwame, gets a complaint that an attendee count looked wrong during a training call, and he wants a history of what the server received and when. The webhook handler in the Zoom plugin's meeting dashboard example (anthropics/knowledge-work-plugins) keeps one. Each event that passes signature verification is appended to the meeting's `events` array:

```javascript
meeting.events.push({
  type: event,
  timestamp: new Date().toISOString(),
  data: payload
});
```

An entry records the event type, an ISO timestamp taken on the server, and the payload. Logging comes before the `switch` statement that updates meeting state, so even an event type with no matching case is logged. After the state update, the handler replies with `res.status(200).send()`. Kwame can read through the array in order and compare it with the participant list.